A click on a live site can change something real, and the text on that site comes from outside your application. Both points apply whenever Claude reads and acts on live webpages through a browser you run: nothing a page provides should be trusted as input, and Claude's actions may produce real consequences. This warning attaches to the browser use tool on Claude Platform, whose security considerations deserve a read ahead of deployment.